Checking that a page on a local dev server still renders after an edit, or stepping through a bug report one action at a time, are jobs that Claude can do in Claude Code once it has a browser. You can follow along, because a browser window opens while it works. Claude's output also identifies each tool call by server name and action, for example `playwright` and `browser_navigate`. The Model Context Protocol (MCP) server that provides this browser is the Playwright MCP server.